**Case files get rewritten in place, so I assume I need to re-read Safety Notice files for edits too?**

You don't. In Enterprise Frontier Safeguards (beta), Anthropic can overwrite a Safety Case file, but it never changes a Safety Notice file. A Safety Notice is Anthropic's message about your cases or your organization, and each file lives at `review-notices/<id>.json`, named by an ID that starts with `rvn_`, for example `review-notices/rvn_01Jt5Yw2MnQx8VbK4zRcHd6F.json`. In Google Cloud Storage, that prefix sits inside a folder named after your Anthropic organization ID. One read per file is enough.

The gap to plan for is coverage. Anthropic writes only some Safety Notices as files, so the bucket gives a partial view. Poll the Safety Cases API for the complete list.